**`ecdsa_p256_sha256` keys in the transparency log**

`ecdsa_p256_sha256` is an `algorithm` value in the key set of the Access Transparency transparency log (beta, Compliance API). A key of this type signs a checkpoint with ECDSA P-256 over the SHA-256 of the note body (the bytes before the blank line), and the signature is encoded as ASN.1 DER. Decoding the base64 portion of its `verifier_key` yields the byte `0x02` and then the DER-encoded public key. Tooling for tlog-tiles that supports ECDSA note keys accepts the string; the Go module `github.com/transparency-dev/formats` is one example.